The `url` field of a `document` block's `source` holds the address of a PDF for the Claude API to cite. It is paired with `"type": "url"`, and the request carries neither encoded file data nor a Files API reference. Citations are switched on at the block level, shown here in Python:

```python
{
    "type": "document",
    "source": {
        "type": "url",
        "url": "https://assets.anthropic.com/m/1cd9d098ac3e6467/original/Claude-3-Model-Card-October-Addendum.pdf",
    },
    "citations": {"enabled": True},
}
```

As with any PDF, a scan lacking extractable text can't be cited.